**A dashboard that shows every scan reason as a finding**

Imagine a dashboard that lists plugin versions from Claude Platform's Plugins API and prints each scan's explanation under a column titled "Problem found." Some rows in that column would be wrong. The explanation describes a problem the content scan found when the scan is `completed` with `fail`. When the scan is `errored`, the same text only explains the error, and no `assessment` accompanies it. Both meanings arrive in `reason` on the `content_scan` object, and the dashboard can tell them apart only by branching on `status` before it uses `reason`.